**Q: I'm new to language migrations. The Claude Code Migration Kit asks "structure-preserving or redesign?" and "what does verification cost?" What is it actually getting at with those?**

Both are calls that the feasibility prompt (`prompts/00-feasibility.md`) in Anthropic's Claude Code Migration Kit asks Claude to make about your repository.

The first concerns architecture: does it translate one-to-one into idiomatic code in the target language, or does the move demand restructuring? The kit's README describes a structure-preserving migration as "same architecture, same data structures, new language."

The second starts from a measurement. Claude times the current build and typecheck as the baseline, then states the scaling assumption behind its estimate for the target language. Each call ends in one committed line naming the files that forced it.